Listing hostnames one by one and using a single wildcard are both valid ways to cover the routes of an MCP tunnel in Claude Enterprise when you issue the server certificate. The list needs a DNS name for every route's hostname, while `*.<your-tunnel-domain>` covers them all. Either form goes in the Subject Alternative Name. Separately, `serverAuth` has to appear in one extension whenever the certificate has that extension, namely `ExtendedKeyUsage`.